An observability engineer wants Claude Code usage data in the company's collector without the text of conversations, and asks whether a developer's shell variables can override that.

The `env` block of Claude Code's HIPAA settings example (anthropics/claude-code) sends OpenTelemetry metrics and events to the organization's collector with prompt text, response text, tool details, tool content and raw API bodies turned off. It also routes traffic through the organization's proxy and turns off error reports, `/feedback`, the feedback survey and `/install-github-app`. She points `OTEL_EXPORTER_OTLP_ENDPOINT` at her own collector before deploying.

Precedence depends on how the session starts. In a terminal, managed `env` values overwrite the shell. When Claude Desktop or a runner starts the session, its launch environment takes precedence.